Where a data handling request should go depends on its subject when you use Claude through Microsoft Foundry:

- A subscription's retention settings: Anthropic account team or Microsoft seller
- A request for legacy zero data retention (Legacy ZDR): Anthropic account team or Microsoft seller
- Enabling the HIPAA configuration on an Azure subscription: Anthropic account team
- Qualification for zero data retention on Covered Models (models that require 30-day data retention unless you qualify): Anthropic account team

All four topics can therefore be raised with the Anthropic account team.